How Inference hooks put an organization's server in the request path

Inference hooks are a feature available only to Claude Enterprise organizations. They let an organization place an AI security server of its choosing between a request and Claude. An AI security server is an HTTPS endpoint that receives the data being checked and answers with a verdict, which is either allow or deny.

The mechanism is a round trip. The data that the organization chose to check travels out to its AI security server, the server sends a verdict back, and the item is held until that verdict arrives, before Claude processes it. Prompts and tool calls are checked by default. Uploaded files can be checked as well through file checks, a part of Inference hooks that is in beta.

The effect of a verdict depends on the enforcement state. With **Enforce verdicts** off, the server is never contacted, so no round trip takes place. With **Enforce verdicts** on and **Mode** set to **Shadow mode**, the server receives data and returns verdicts, but a deny blocks nothing. With **Enforce verdicts** on and **Mode** set to **Allow the request** or **Block the request**, a deny blocks the request.

Developing an integration means building the server at the far end of this exchange. That work has three parts: implementing the schemas for requests and verdicts, verifying the signature on each signed request, and handling the operational semantics of Inference hooks.